Fixing a broken test harness and fixing a weak answer are different jobs, but a column of scores from a Claude app eval cannot say which job a given zero calls for. The cause has to be captured separately at the time the attempt fails. The runner therefore tags each failed attempt as a refusal, a harness-or-serving error, a timeout or a genuine failure, and that tag is the attempt's failure class.